A bakery owner named Luis wants a dedicated space in Claude for planning his holiday menu, separate from his other chats, and he isn't sure where to begin. What he needs is a project, a self-contained workspace with its own chats, knowledge base and instructions. Setting one up takes a few minutes:

1. Hover over the left sidebar and click "Projects," or go directly to the projects page.
2. Click "+ New Project" in the upper right corner.
3. Enter a descriptive name, such as "Holiday Menu Planning."
4. Write a brief description of the work. Claude doesn't see this text directly; it reminds people what the project is for.
5. Choose the visibility. A project can stay private or, for Claude for Work users (Team and Enterprise plans), be shared with the organization.

Luis works alone, so he keeps his project private.